**Memory issues: what does the /performance-optimization example check for?**

Five problems appear under the Memory Management heading of performance-optimization.md, the example Claude Code slash command in Anthropic's guide to CLAUDE.md files (November 25, 2025). The prompt asks Claude to look for memory leaks or retained references, and for code that loads an entire dataset when streaming is possible. It also names excessive object instantiation in loops, large data structures kept in memory unnecessarily, and missing garbage collection opportunities. In the file, the block reads:

```markdown
### Memory Management
- Memory leaks or retained references
- Loading entire datasets when streaming is possible
- Excessive object instantiation in loops
- Large data structures kept in memory unnecessarily
- Missing garbage collection opportunities
```